The re-declaration message, after Claude API on-demand compaction (beta `compact-2026-09-04`), is a `role: "system"` message restating instructions and tool changes that lapsed with the summarized messages. It goes on the first request that adopts the `compaction` block, directly after that request's new `user` turn, and stays there on later requests. Placing it between the block and the kept turns breaks the kept turns' thinking. Tool changes are omitted when the block has `tool_changes`.

```python
# Python: order of messages on the adopting request
messages = [block_message, *kept_turns, new_user_turn, system_redeclaration]
```